`mount_path`, a field on a file resource in Claude Managed Agents (beta), sets where the file appears in the session sandbox. Its value is rooted under the session's uploads directory, `/mnt/session/uploads/`, and not at the filesystem root. Consider this Python entry:

```python
resources = [
    {"type": "file", "file_id": "file_abc123", "mount_path": "/data.csv"},
]
```

The leading slash does not put the file at `/data.csv`. The agent reads it at `/mnt/session/uploads/data.csv`.